Helena by Enrich Labs, the Claude marketplace plugin for an autonomous AI marketing agent named Helena, includes analytics among its listed functions. Helena tracks performance across channels and reports on five measures: traffic, leads, conversions, CPA and ROAS. CPA stands for cost per acquisition, and ROAS stands for return on ad spend.